My agency background tells me TV buying is slow and expensive. What does Vibe.co say changes when it's hooked up to Claude?

Vibe.co's own pitch starts from the same view of the past. Its Claude marketplace listing says, "TV advertising used to take a big budget and weeks of back-and-forth. With Vibe.co and Claude, it takes a conversation." That comparison is the company's claim about its product. In practical terms, connecting Vibe.co, a self-serve streaming TV platform, to Claude lets an advertiser plan, launch and optimize TV campaigns in conversation. Vibe.co compares the experience to asking a colleague for help.